Hannah, a data engineer, has Claude Code sessions upload large exports to a storage server in her network. Mapping the traffic, she wants to know whether each file makes a detour through Anthropic.

Through the self-hosted Agent Proxy, today it doesn't. The proxy sends Anthropic a check describing each request, and today checks don't include request or response bodies. Bodies pass directly between the proxy and the host. One exception is GitHub traffic that the proxy relays to Anthropic in sessions using Anthropic-managed git. Also, when the host is Anthropic's, such as one allowed by default, the request reaches Anthropic or the provider that serves the site, body included. For example, a third-party provider serves `code.claude.com/docs` and `claude.com/docs`. What Claude itself reads and writes still reaches Anthropic, such as in the session's transcript.